A bike-share help bot sends metrics for every Claude call: how long it took, how many retries happened and which status came back. Its developer learned that async responses in 1.x of the `anthropic` Python SDK need `await`, and began adding the keyword to the metrics lines too.

Those lines should be left as they were. On the object returned by `.with_raw_response`, seven members are unchanged from 0.x: `.headers`, `.status_code`, `.url`, `.request_id`, `.retries_taken`, `.http_response` and `.elapsed`. They are plain attributes on `APIResponse` (sync) and on `AsyncAPIResponse` (async), and they are never awaited.

```python
raw = await client.messages.with_raw_response.create(...)
print(raw.status_code, raw.elapsed, raw.retries_taken)
message = await raw.parse()
```

What gains `await` on async clients is reading the body, through `parse()`, `json()`, `text()` and `read()`.